A school librarian keeps a sticky note on her monitor with four words on it: Delegation, Description, Discernment, Diligence. She consults it only for big projects, because ticking through it feels too stiff for a weekly newsletter or a book display blurb. She wonders whether it will always feel like a procedure.

Those four words are the 4Ds from Claude Academy's course AI Fluency for K-12 Educators, and the lesson "Tying it all together" answers both of her doubts. The full 4D workflow can be applied to the work an educator does every day, so the newsletter qualifies. The 4Ds also become invisible when they are used well. They stop feeling like a framework being followed and start feeling like how she works. The lesson's exercise has her run all four together on a real upcoming task from her own job.